The Zoom plugin's iOS Reference Map, a file about the Zoom Meeting SDK for iOS, contains a crawl coverage snapshot, which is a count of the pages captured from Zoom's documentation. The snapshot records `55` docs pages and `643` API reference pages. The Zoom plugin is a partner-built Claude plugin in the anthropics/knowledge-work-plugins repository on GitHub.